**Q: Where's the setting for Cowork's global instructions? Can't find it.**

It lives in Claude's Settings. To set the standing brief that applies to every Claude Cowork session:

1. Open **Settings** in Claude.
2. Search for "instructions".
3. Select **Instructions for Claude**.
4. Write your brief and save it.

Check the results for one exception before you start typing. If a separate field named **Global instructions** is also listed, that is the field to use for Cowork tasks. When no such field appears, **Instructions for Claude** is the right place. You only need to do this once, since Claude references the saved brief in every chat and every scheduled task.